Comparing transport modes, mapping a complex itinerary and making on-the-go decisions are the three uses that one travel plugin's page in the Claude marketplace singles out. In each case the page says the aim is to help the user understand the options and pick the best way to reach a destination. That page belongs to the Rome2Rio plugin.